An agent loop that continues paused server-tool turns by resending the assistant content needs a change when its Claude Messages API requests start enabling Resumable Messages, which are in beta. If the continuation enables the feature and includes no token, the API can answer with a 400 error. For these requests, a response that stopped with `pause_turn` (the server-tool loop reached its iteration limit) is continued with that response's resumption token.